The `ant` CLI and curl are two equivalent surfaces for driving Claude Managed Agents, according to the CMA API reference in Anthropic's launch-your-agent skill. The CLI is installed through Homebrew:

```bash
brew install anthropics/tap/ant
```

The same reference says that the Python and TypeScript SDKs mirror these surfaces exactly, with calls that follow the pattern `client.beta.<resource>.<verb>`. A command such as `ant beta:agents create` therefore has a curl counterpart that sends a request to the agents endpoint.